Should a configuration file hold a dated version string or an alias for Anthropic's Claude Sonnet 5.6? There is no such choice to make, because the model has neither a date suffix nor a separate alias. It has one fixed ID. Code that used to name a model with a date at the end, as Claude Sonnet 4 code did with `claude-sonnet-4-20250514`, now takes a shorter undated value, which on the Claude API is `claude-sonnet-5-6`.